You may want to see how the browser console of self-hosted Claude Managed Agents works before an administrator connects it to your identity provider. For a trial on one machine, that sign-in setup can be skipped. The release includes a stand-in for this purpose, the mock sign-in provider, and the one-machine trial of the console relies on it.